**What do the numbers across the top of a `claude plugin eval` HTML report mean?**

The verdict line and tiles tell you whether your Claude Code plugin helped over the whole suite.

- **Suite score** averages each case's with-plugin score.
- **Ablation Δ** is how far the suite score lies above or below the baseline score, which comes from running cases without the plugin.
- **Cases** is the number of cases that met the threshold, set with `--threshold`.
- **Perfect runs** is the share of with-plugin runs in which every grader (a pass/fail check on Claude's output) passed.

A three-case suite might show the verdict "Plugin effect: +33.3 pts vs baseline, improved 2, flat 1, regressed 0 of 3 cases".